**Opus 5 or Sonnet 5.5 chosen as classifier, default model used**

Naming Claude Opus 5 or a later Opus, or Sonnet 5.5 or a later Sonnet, as the reviewer for Claude Code auto mode has no effect on who reviews: your actions are still checked, but by the default classifier model. Those models are ones Claude Code refuses as the classifier. To change the reviewer, put a different full model ID in `CLAUDE_CODE_AUTO_MODE_MODEL`, the variable supported from Claude Code v2.1.302.